**Widening file access and blocking writes in a self-hosted sandbox**

An agent in a Claude Managed Agents (beta) self-hosted sandbox may need its file tools (`read`, `write`, `edit`, `glob`, `grep`) to reach a directory outside the working directory. With the SDK helpers, you add that directory to `allowed_roots` in Python, `allowedRoots` in TypeScript or `AllowedRoots` in Go. To have `write` and `edit` refuse any path under a directory, put it in `read_only_roots`, `readOnlyRoots` or `ReadOnlyRoots` respectively. Both lists are set on `AgentToolContext`, the object that defines the path policy for tool calls.